A compounding technician will be mixing an infusion drug for a new trial and asks the study team what liquid to use, where to work, and when to throw a bag away. The clinical-trial-protocol skill in Anthropic's anthropics/healthcare repository has Claude put these answers in the preparation instructions of protocol Section 6.3. Where reconstitution applies, the protocol gives diluent type and volume, mixing instructions, final concentration and stability afterwards. Where dilution applies, it gives final volume, compatible diluents such as 0.9% NaCl or D5W, and incompatibilities. Special handling covers cytotoxic precautions, biohazard handling and personal protective equipment (PPE). The preparation area is named, such as a biological safety cabinet or sterile compounding area. Visual inspection describes the expected appearance and rejection criteria such as particulates or discoloration, and the required label elements are listed.